**I have the `developer` role in Claude Console, which lets me manage API keys. So I can create an Admin API key for my audit script myself?**

No. A Console Admin API key can be provisioned only by an organization member who holds the admin role, and `developer` isn't that role. Ask one of your admins.

You can recognize this credential by its prefix, `sk-ant-admin...`. When your script calls the Admin API (the API for managing members, workspaces, invites, and keys programmatically), it can put the key in either the `x-api-key` header or the `authorization: Bearer` header. One limit to plan around: service-account, federation-issuer, and federation-rule endpoints require an `org:admin` access token instead, as do sensitive actions in a Claude Console organization by default.